`finance-manage` is the skill in Windsor.ai for Finance, a Claude plugin, that makes confirmed changes in Stripe and QuickBooks Online through Windsor.ai. Its listed actions include creating Stripe customers and subscriptions, and creating, importing, updating, recategorizing, voiding and deleting transactions in QuickBooks.